**Tracking auto-recharge changes for an API prepaid organization**

An API prepaid organization can have auto-recharge turned off or have its auto-recharge settings changed, and the Claude Compliance API logs each case under its own activity type. In the results of `GET /v1/compliance/activities`, turning auto-recharge off appears as `prepaid_auto_recharge_disabled`. A change to the settings appears as `prepaid_auto_recharge_updated`. Either value can go in the `activity_types[]` filter:

```
GET /v1/compliance/activities?activity_types[]=prepaid_auto_recharge_disabled
```